The AWS Agents for DevSecOps plugin for Claude Code investigates production incidents. Its method is to query logs, metrics and traces across the observability tools that the user has connected. A user starts such an investigation with a conversational prompt in the editor, for example "Investigate why my service is returning 500 errors".